# Alert rules for a dashboard that watches async tools sessions

This specification covers monitoring for Claude Managed Agents sessions created with async tools (beta, header `managed-agents-2026-04-01`). Errors that occur while such a session runs arrive as events on its stream, and the dashboard reads them from there.

**Rule 1: `session.error` followed by a status of `running`.**
Severity: informational. The dashboard must not label this a hang. Many errors stop the agent and leave its scripts open, and the session is expected to stay `running` while scripts are open. Show the operator a button that interrupts the agent, because an interrupt is what ends those scripts. The operator decides whether to press it.

**Rule 2: an error of type `model_request_failed_error`.**
Severity: needs investigation. The type covers failed model requests generally, so the alert can't state a cause on its own. Attach these two prompts for sessions with async tools:

1. *Does the workspace still allow this session's inference geography?* If it doesn't, allow the geography again and then send a message.
2. *Did the Messages API refuse async tools for the thread's model or the organization?* If so, begin by interrupting the agent so that its open scripts end. A new session follows.

**Rejected proposal: matching a geography name in the error text.**
One draft routed Rule 2 alerts by searching the error's message for the geography. That filter would miss the very case it targets, since the message doesn't name the geography when the workspace disallows it. The first prompt therefore appears on every Rule 2 alert.